**The Verification Test: three probes and a stretch goal**

The Verification Test in Claude Academy's Next Token Prediction lesson runs three probes in a domain the learner knows well. Probe 1, the capability zone, asks the AI to explain or summarize a well-known concept. Probe 2, specificity under pressure, asks for five checkable specifics, verifies each and scores accuracy out of five. Probe 3, sampling in action, repeats that same request in a fresh conversation and compares the two outputs. The stretch goal re-runs Probe 2 in a tool with citations enabled, like Research mode in Claude, and scores it again.